**Decision guide: does an agent need Checkly MCP, and which tools apply?**

Checkly MCP is the official MCP (Model Context Protocol) server from Checkly, which gives an agent named tools to call. Its Claude marketplace listing recommends it when an agent needs to trigger existing checks, or needs live Checkly account context, check status, check results, test sessions, root cause analyses, result assets, status pages, incidents or account environment variables. The questions below match three of those areas to the listed tools.

**Is the task about a test session?**
Use `get-test-session` for the session. Its results come from `list-test-session-results` and `get-test-session-result`. For result assets, the pair is `list-test-session-result-assets` and `fetch-test-session-result-asset`.

**Does it concern a status page or an incident?**
Pages are covered by `list-status-pages` and `get-status-page`. Existing incidents are covered by `list-status-page-incidents` and `get-status-page-incident`, and a new one calls for `create-status-page-incident`.

**Is the need an account environment variable?**
Three tools apply: `list-account-environment-variables`, `get-account-environment-variable` and `create-account-environment-variable`.

**Is the question about the account or its people?**
The tool `get-account-entitlements` covers entitlements, `list-account-members` covers current members, and `invite-account-member` covers invitations.

A task about check results, check performance or root cause analysis also falls within the listing's guidance, and Checkly MCP has separate tools for those subjects.